**Four mistaken beliefs about the sample Python async tool loop**

The sample Python loop for async tools on the Claude Messages API answers slow calls with a `"running"` result and delivers the outcome later. Developers who adapt it can start from the wrong assumptions below.

*"Ten retries will carry it through any outage."* The client is created like this, up from the SDK's default of 2:

```python
client = anthropic.Anthropic(max_retries=10)
```

Those retries usually finish in under a minute, or take longer if the API says how long to wait. When the last one fails, or the error is one that the SDK doesn't retry, the loop ends and its `finally` block stops the running work.

*"Wrapping the SDK in a retry loop is always wrong."* It is normally discouraged. Running work that must outlast the SDK's retries is the exception. Catch overload and connection errors, and send the request again while calls are running, pausing between attempts and capping them.

*"An exception in a tool should propagate."* A quick tool that fails, or a slow tool that can't start, gets a `failed` result, and the loop continues. The sample loop does this. The programs in the docs tutorial "Build an async tool loop" leave it to you for your own tools.

*"Only the text of a response needs saving."* A response can contain thinking blocks, so the whole `content` goes into `messages`, as in the sample loop. Display is a separate matter: the loop prints `text` blocks only, so text returned in a `thinking` block never reaches the user's screen.